**Questions and answers: how the legal-clinic setup learns what a clinic does**

These answers concern `/legal-clinic:cold-start-interview`, the one-time setup skill in Anthropic's legal-clinic plugin for law school clinics (GitHub repository anthropics/claude-for-legal).

**Which practice areas does it list?**
Part 1 of the interview offers immigration, housing, family law, consumer protection, criminal defense, civil rights and other. More than one can be chosen, since many clinics handle overlapping issues.

**Why does the practice area matter?**
It feeds `/client-intake` and `/draft`. Each area comes with its own intake template and document templates, so the answer is what switches the plugin between, say, an immigration-clinic workflow and a housing-clinic workflow.

**What happens when a clinic matches none of the categories?**
The skill anticipates international human rights, tribal court, military justice, environmental justice, entrepreneurship/transactional, appellate-only and mediation/restorative-justice clinics, among others. It instructs Claude to ask for a free-form description and to build the clinic's profile from it. Claude then flags each template field as filled, adapted or left empty because it doesn't apply.

**Why accept a profile with empty fields?**
The skill's stated view is that a forced fit produces a worse profile than a sparse one built from what is actually true.

**How does the skill learn the clinic's formats?**
It takes them from the clinic's own documents. Its approach is templates-first: an uploaded document is read and its format matched, so the professor is not asked to describe it.

**How many documents does it want, and of what kind?**
The target is ten to twenty across the interview. The skill mentions the handbook, filing guides, local rules, intake forms, example case files, sample motions and sample client letters.